The Claude Console won't let the developer of a genealogy site publish his login app. He edited a tab an hour ago and never saved it, and unsaved changes block publishing.

For an OAuth app using Sign in with Claude, a beta service, the submission goes like this:

1. Save pending changes on every tab, then click **Submit for review** on the app's page.
2. If the dialog shows **Prove your domain**, add its TXT record where the domain's DNS is managed and click **Check**. Once the domain reads **Proven**, click **Continue**.
3. If **Include your connectors** appears, read the guidance on submitting connectors with an app's review before selecting any.
4. If there is a checkbox for accepting terms, select it. Click **Submit for review** to finish.

The domain, connector and terms parts appear only when the dialog displays them.